**Which fields do I actually have to put at the top of a SKILL.md file?**

*I'm writing my first Agent Skill for Claude Code, and the examples I find all have different headers. What's the minimum?*

Two fields: `name` and `description`. They go in the frontmatter, the YAML metadata block between `---` lines at the top of SKILL.md, and a basic skill works with nothing else. Fields such as `allowed-tools`, which pre-approves tools, and `model`, which picks the Claude model for the skill, are optional.

Examples vary partly because the fields come from two places. The agent skills open standard defines the core set, and Claude Code adds a few of its own on top, `model` being one of them.